**`structuredContent` in `tool_use_result` (TypeScript Agent SDK)**

`structuredContent` is a member of `tool_use_result`, the structured output field on `SDKUserMessage`, for an MCP tool that returns structured content. It holds what the server sent. Next to it, the `content` member holds the `McpOutput` value. Results from subagents don't carry `structuredContent`, so code should allow for its absence.

```typescript
function mcpParts(message: SDKUserMessage) {
  const result = message.tool_use_result as
    | { structuredContent?: unknown; content?: McpOutput }
    | undefined;
  return { sent: result?.structuredContent, output: result?.content };
}
```